**Q: Here's what worries me about the Sentry autofix quickstart. The PR passes the checks and gets opened, and then the agent pushes one more commit. What stops that?**

Two measures do. As soon as the pull request is open, the host server in the Sentry autofix quickstart (anthropics/claude-quickstarts) replaces the Managed Agents session's repository token, which leaves the session unable to push again.

The second measure is a backstop. When the session ends, the host inspects the branch one more time. It closes the pull request if later commits would not pass its checks, and it also closes it if the branch can't be read. Those checks refuse commit messages that would close another issue and changes under `.github/`.